A museum educator has a dozen older Claude workspaces for school tours, set up the way she likes. Her organization just enabled a version in which Claude runs parallel threads, and she worries that the old ones have vanished and that she can't make another in the familiar style.

Her older workspaces are classic projects. With the new version of Claude projects, in public beta on Team and Enterprise plans, classic projects stay where they are, and both kinds show in the same list.

She can still create a classic project. In chat or Cowork, she opens the New project dialog and turns off Project coordinator. That option is on by default when Projects is on for the organization, so she needs to turn it off to get the classic version.